`claude_code_self_hosted_orchestrator_pool_pending_sessions` is the total number of sessions waiting on a runner for a Claude Code self-hosted environment, and `claude_code_self_hosted_orchestrator_pool_active_sessions` is the number currently assigned to an alive runner in it. In these names, `pool` means the environment. Both are environment-wide aggregates, so every instance of the orchestrator, the process that starts runners as sessions queue, reports the identical value. Combine them across instances with `MAX` rather than `SUM`. Self-hosted environments are in public beta on Team and Enterprise plans.